**On Bun, is the proxy value an object with a `url` field or plain text?**

*I've seen both shapes in Anthropic TypeScript SDK examples and can't tell which belongs to my runtime.*

Bun takes plain text: a URL string assigned to the `proxy` key inside `fetchOptions`. The `fetchOptions` client option is where the SDK accepts runtime-specific proxy settings, and for Bun it looks like this:

```typescript
const client = new Anthropic({
  fetchOptions: { proxy: "http://localhost:8888" }
});
```

The object form you remember, `proxy: { url: "http://localhost:8888" }`, comes from Deno, where it's an argument to `Deno.createHttpClient`. Node.js differs again and uses a `dispatcher` key. The SDK supports Bun 1.0 or later.